To pick a model for its debate-practice app, a team runs the same 80-turn argument against a lineup of recent Claude models. The harness should upload only each new rebuttal, and the team needs to know which candidates allow that.

Message threads (Messages API beta, header `message-threads-2026-08-12`) hold the conversation on the server briefly and support these 5-series models:

- Opus: `claude-opus-5`, `claude-opus-5-5`, `claude-opus-5-6`
- Sonnet: `claude-sonnet-5`, `claude-sonnet-5-5`, `claude-sonnet-5-6`
- Haiku: `claude-haiku-5-5`
- Fable: `claude-fable-5`, `claude-fable-5-1`, `claude-fable-5-2`
- Mythos: `claude-mythos-5`, `claude-mythos-5-1`, `claude-mythos-5-2`

`claude-mythos-preview` is supported too. Because `model` is a fixed field on a thread, the harness opens one thread per candidate with `"thread": {"type": "create"}` and continues each from its own latest response `id`.